Gareth administers Claude Code for his company and has set Sonnet 4.6 as the organization's model in managed settings. A developer asks whether her recurring local jobs will use that model too.

In Claude Code Desktop, the model menu of a scheduled task answers this. When **Only on this computer** is on and the account can use the model that the organization set in managed settings, the menu button shows **Default** with that model's name, here **Default · Sonnet 4.6**. Where Desktop can't name the model, the button reads **Default · Set by admin** instead.

If the developer keeps **Default**, Desktop starts runs with the organization's model. Gareth mentions one exception: a catch-up run that starts as the app opens can use the runtime default for her account instead.